# The work in front of the MCP Tasks and Events Working Group

The Tasks and Events Working Group (WG) of the Model Context Protocol (MCP) has two jobs. It continues the development of Tasks, MCP's foundation for durable asynchronous execution, and it defines how servers proactively tell clients that state has changed. Its charter turns those jobs into three active work items, each recorded with a status, a target date and a champion, though not every field is filled in.

The first item is "Tasks stabilization and core protocol promotion". It concerns the `io.modelcontextprotocol/tasks` extension, and its status is In Progress. Luca Chang of Amazon Web Services (GitHub @LucaButBoring) champions it. The target date for this item is empty, so the charter sets no day by which Tasks enters the core protocol.

SEP-3415, the Events Extension, is the second item. A SEP is a numbered proposal for the MCP specification, and this one is the Events specification. It carries the status Final, and its champion is Peter Alexander (GitHub @poita).

The third item is a reference implementation in Tier-1 SDKs. Reference implementations, in this group's scope, are SDK components that demonstrate server-initiated notifications and client-side callback handling. This item has a target date, written as "End April", but it has no status, and its champion is still marked TBD.

The three entries are therefore complete in different ways. Tasks stabilization has a status and a champion without a date. SEP-3415 is the one item marked Final. The SDK item is the only one with a target date and also the only one without a named champion.